# Scenario: one vault, two MCP servers, one issuer

An operations agent in Claude Managed Agents needs a ticketing server and an inventory server, and both support workload authorization grants (WAG). WAG is a beta feature, available by request, that lets an agent call an MCP server under its own identity. Each server gets its own `wag` credential.

Setup begins with a vault, created here with the Python SDK. Its ID feeds both later commands.

```python
vault = client.beta.vaults.create(display_name="Service accounts")
print(vault.id)
```

Suppose the output is `vlt_011CZkZDLs7fYzm1hXNPeRjv`. The ticketing credential goes in through the `ant` CLI. The `--auth` flag is deliberate, as certain `ant` releases silently discard `scope` when `auth` arrives on standard input.

```bash
ant beta:vaults:credentials create \
  --vault-id vlt_011CZkZDLs7fYzm1hXNPeRjv \
  --display-name Tickets \
  --auth '{type: wag, mcp_server_url: "https://mcp.example.com/mcp", scope: "tickets:read"}'
```

The inventory credential goes in through cURL, with the vault ID in the path. A CLI sign-in token authenticates the call, and any other supported credential would also work in that header.

```bash
curl --fail-with-body -sS \
  https://api.anthropic.com/v1/vaults/vlt_011CZkZDLs7fYzm1hXNPeRjv/credentials \
  -H "Authorization: Bearer $(ant auth print-credentials --access-token)" \
  -H "anthropic-version: 2026-10-21" \
  -H "anthropic-beta: managed-agents-2026-04-01" \
  -H "content-type: application/json" \
  -d '{
    "display_name": "Inventory",
    "auth": {
      "type": "wag",
      "mcp_server_url": "https://inventory.example.com/mcp",
      "scope": "inventory:read"
    }
  }'
```

Both responses show the same `issuer` inside the `auth` object, in the form `https://identity.anthropic.com/issuers/iss_abcdefghijklmnopqrstuv`. That match is expected: the issuer identifies the organization in every grant, and all of an organization's `wag` credentials share it. The URL will not open in a browser. Register it in full with each MCP server's authorization server and give the agent access there. The location differs from server to server, so look in each one's documentation or admin settings.